How much certificate work should the setup component of a Claude Enterprise MCP tunnel stack do for you? Handing it the certificate authority (CA) as well as the server certificate corresponds to the setup token. Leaving it just the server certificate is "your own CA". Doing both jobs without it is "your own server certificate". These three are the available certificate options.